**Checking the effort level once Claude Code has switched models**

After a safety-flagged request moves a Claude Code session to a fallback model, the effort level may differ from that model's default. A session that went from Opus 5.5 at `medium` to Opus 4.8 remains at `medium`, for example. To see which level is set for the session, run `/effort status`, and to set a different one, run `/effort`.